Escalation from Claude Haiku 5.5 to another model preserves its `thinking` blocks, the reasoning from earlier turns, in six cases: Claude Sonnet 5.5, Claude Sonnet 5.6, Claude Opus 5.5, Claude Opus 5.6, Claude Fable 5.2 and Claude Mythos 5.2. Model switches behave alike on every platform that offers both models. For any other target, the Claude API leaves the blocks out of the call, gives `model_binding_mismatch` as the reason and returns 200.